**So my app uses nothing but `web_search` through the Claude API. I was about to build the whole "run tool, send result, repeat" machinery from the tutorials, then wondered whether I even need it here.**

Normally you don't. When a turn calls only server tools (`web_search`, `web_fetch`, `code_execution`, `tool_search`), Anthropic's server-side loop runs the operation and feeds the output to the model before the response reaches your application. You enable the tool and read the final answer, with `server_tool_use` blocks showing what ran.

One caveat deserves code: the server-side loop can stop before it completes. The most frequent cause is a pause, which arrives as `stop_reason: "pause_turn"` and means the work is unfinished. Check the stop reason before treating the response as final.